**Q: How do I tell the Claude API "this batch request is on us" when our app has Linked billing set up?**

You have two options for each request in the message batch. Set `bill_to` to `self`, or leave out the `billing_policy` field entirely. Both send the request as one that your organization pays for, and it's billed to you as usual.

Linked billing is the beta Claude Platform OAuth feature through which a customer's Claude organization pays for usage in your product, but Message Batches can't bill a customer. Only requests that send `billing_policy` need the `user-profiles-billing-2026-10-01` beta header, so omitting the field avoids that requirement. Neither option is open to an organization that Anthropic has limited to billing customers: such an organization can't use Message Batches.